**Q: I'm modeling plugin marketplaces in our database. What basic identifying fields come back, and do I have to handle renames?**

Each entry in the `data` array from `GET /v1/organizations/plugin_marketplaces`, in the Claude API's beta Plugins API for Claude Enterprise, is a `BetaPluginMarketplace` object. Its `type` is always `plugin_marketplace`, its `id` begins with `marketplace_`, and `created_at` is an RFC 3339 timestamp. The `owner` is either the organization or the member whose personal marketplace it is. Renames aren't a concern, because `name` is fixed for the marketplace's lifetime. This excerpt shows those fields, with the others omitted:

```json
{
  "id": "marketplace_01HxQ3v9KpZ2mTn8RwLc4Ys7",
  "created_at": "2026-03-14T09:26:53.589793Z",
  "name": "engineering-tools",
  "owner": {
    "type": "organization"
  },
  "type": "plugin_marketplace"
}
```